**Automatic registration of `claude-plugins-official`**

`claude-plugins-official` is the official plugin marketplace, a catalog that Claude Code installs plugins from. Claude Code normally registers it without any action from you the first time you start an interactive terminal session. If you have only used Claude Code through the VS Code extension, that step hasn't run yet. Claude Code also skips or defers it in three cases:

* A policy blocks the source.
* `CLAUDE_CODE_DISABLE_OFFICIAL_MARKETPLACE_AUTOINSTALL` is set.
* An earlier attempt failed and is waiting to retry.